**Making Claude for Outlook forget your writing style on a device**

To erase the style guide, scratchpad, saved draft edits, and draft preferences that Claude for Outlook keeps in `claude-mail-style` on a device, one setting is enough. Expect to lose your own typed text in the Writing style field, because the field is emptied completely. Three things survive: memory notes, saved conversations (where earlier messages may still contain scratchpad text or proposed style changes), and whatever already went to the model endpoint. Open the add-in's settings, go to "Writing style", and select "Delete what Claude has learned about my writing".